**Letting a merge count as sign-off for agent changes**

In a user's own repository, merging to the default branch can authorize an update to Claude Managed Agents resources. Pull requests only preview, with `ant apply --dry-run agents environments`. Pushes to the default branch, and nothing else, run `ant apply --yes agents environments`, after which the job commits `claude-lock.json`, the file of resource IDs. Start the Anthropic CLI (2.18.0 or later) in the directory where that lock file lives. List the resource directories the project actually has, since walking `.` would also apply look-alike files from elsewhere in the repo.